**Custom content compared with plain text and PDF for citations**

Custom content documents are the citation document type that the Claude API recommends for lists, transcripts, text with special formatting, and cases that need more granular citations. The other two types work differently. Plain text documents, best for simple text and prose, are chunked into sentences automatically. PDF documents have their text extracted and then split into sentences as well. Custom content receives no additional chunking, so the developer's own blocks are what Claude cites.